**Turned on `inference.thinking_binding` and some turns started failing behind our Messages-format gateway. What did I skip?**

Check what your gateway forwards. On a self-hosted Claude Managed Agents server with `inference.provider: gateway` and `format: anthropic-messages`, setting `inference.thinking_binding` to `true` keeps a model's earlier thinking. That depends on the gateway passing along two things: the whole `anthropic-beta` header and the `thinking.block_binding` request field. If it doesn't forward them, turns can fail.

The order is to verify the forwarding first and enable the setting second:

```yaml
inference:
  thinking_binding: true
```

If the gateway turns out to strip the header or the field, fix that on the gateway before you leave the setting on.